**Slash commands in Claude Code**

"Slash commands" is an older Claude Code term, and the current name is simply commands. The word "slash" was dropped from the product copy. Commands such as `/config`, `/teleport` and `/schedule` are still written with a leading `/`. The older two-word phrase keeps turning up in blog posts, community content and earlier docs.